A product manager for an AI tutoring platform that serves schools asks whether the team can launch the no-storage tier now and sort out who qualifies next quarter. The developer remembers that Anthropic mentioned a later date for one model.

On Claude Platform, the default deadline comes before the offer. The eligibility steps for zero data retention (ZDR) must be finished before an end customer, meaning a customer of the platform, is offered ZDR on the models that the check covers. There is one exception. If Anthropic has given the platform a later date for a specific model, the steps for that model are due by that date instead. The extension belongs to that model alone. It may not delay everything either, because the Platform Zero Data Retention terms might need to be accepted before that date.